**Link status checks in Linked billing**

A link status check is the developer's own test of whether a customer's Claude organization is still connected to the app. Linked billing, in beta on Claude Platform, leaves this work to the developer because a customer's unlink produces neither a webhook event nor an email on the developer's side. The customer's Admin and Billing members are the ones emailed about it. How frequently each customer gets checked is a decision for the developer to make.